Copying a working request from one file into another, a developer on a pharmacy stock-alert tool changed the call to go through the client's pre-release methods and left the imports as they were. The params object and the `Message` variable no longer line up with the new call.

The cause is a shared class name. The Anthropic Java SDK contains `MessageCreateParams` in two packages. Regular calls use `com.anthropic.models.messages.MessageCreateParams`. Beta calls made with `client.beta().messages().create(...)` take `com.anthropic.models.beta.messages.MessageCreateParams`, and what they return is a `BetaMessage`. Fixing the file means changing the imports and the result type:

```java
import com.anthropic.models.beta.messages.BetaMessage;
import com.anthropic.models.beta.messages.MessageCreateParams;

BetaMessage message = client.beta().messages().create(params);
```

Here `params` must be built with the beta package's builder, which is also where `.addBeta()` adds the header for the desired feature.